`%252Fabc%253D%253D` is the correct form of the example meeting UUID `/abc==` in a Zoom REST API URL; `%2Fabc%3D%3D`, the result of encoding it once, is not the form to send. The condition is specific: a UUID that starts with `/` or has `//` inside it. For those values, JavaScript code applies the encoder twice:

```javascript
const encoded = encodeURIComponent(encodeURIComponent(uuid));
```

The Zoom plugin's `build-zoom-rest-api-app` skill in anthropics/knowledge-work-plugins calls this double encoding.